**New to federation: the sample rule for GitHub Actions has `repository_owner` under `claims`. What is that line protecting against?**

It is a second, explicit check on who owns the repository. A Workload Identity Federation (WIF) rule decides which GitHub Actions runs may exchange their identity token for a Claude API access token. The `subject_prefix` field matches the token's `sub` string, which packs owner, repository and trigger together. GitHub also sends the owner as its own claim, and the rule can pin it:

```json
{
  "match": {
    "subject_prefix": "repo:your-org/your-repo:ref:refs/heads/main",
    "audience": "https://api.anthropic.com",
    "claims": {
      "repository_owner": "your-org"
    }
  }
}
```

Matching `repository_owner` serves as defense in depth against edge cases in parsing `sub`. Replace `your-org` with your GitHub organization's name.